**Resuming a Claude Code session from a second computer**

You ran a session on a desktop, noted its ID, and later typed `claude --resume <session-id>` on a laptop. The resume fails even with a correct ID, because Claude Code saved the transcript locally on the desktop and the laptop has no match for it. Go back to the computer where the session ran and resume it there. The error shown on the other machine is `No conversation found with session ID`.